The `ncr-writeup` skill opens the escape-to-RFQ metric of Chain 5 (supplier escape to alternate source) in Claude for Manufacturing, where RFQ means a request for quote. The window runs from escape detected, to supplier-caused determination, to RFQ issued, and no single skill controls it. In the first segment, `ncr-writeup` owns detection and containment speed, alongside the investigation time of `root-cause-capa`. The second segment belongs to `supplier-quote-request`.